Before the log `finalize_log.txt` is written, Claude confirms two things about its simulation documentation: that `parameter_metadata.json` contains each parameter id found in `params.json`, and that all `params_used` listed for the stages in `flow.json` actually exist. Long jobs have a rule as well, since a model run that could exceed 4 minutes is sent to the background with `bg.py`. These steps belong to the process of `sim_finalize.md`, a prompt in the Clinical Trial Forecast skill of the anthropics/life-sciences repository.